**Questions and answers: how Claude spread beyond product engineering at Deepgram**

These answers draw on Anthropic's case study of Deepgram, the voice AI company that rebuilt its engineering on Claude.

*What does Deepgram's engineering leadership say distinguishes Claude?*
Kris Efland, the company's VP of Engineering, named the set of tools around it: "The differentiator is the ecosystem with Claude Code, Cowork, MCP, skills, and subagents."

*What are MCP and skills?*
MCP is the Model Context Protocol. Over it, Claude Code connects to systems that Deepgram's engineers already work in, from Slack and Asana to GitHub and Grafana. Skills are reusable solutions: when a fix is worth keeping, it becomes a `SKILL.md` in the shared `deepgram/agents` repository for the whole company to use and improve.

*Do people outside engineering build with Claude?*
They do, according to the case study. Non-engineers stood up tools of their own, ranging from ops reconciliations to MVP (minimum viable product) apps in days. The recruiting team used Claude Code for its applicant surge.

*What changed for the research team?*
Roughly 80% of its legacy stack was replaced with an agent-native environment, and the case study says that porting models to new hardware is now routine.

*Does each group run on its own separate setup?*
The case study says that the workflows run on the same skills and MCP infrastructure. It credits this with expanding Deepgram's capacity to build and support its voice AI products in engineering, in research, and in customer support.